The engineer who watches her team's API bill finds a message in a colleague's notebook output saying that a session was not archived, and she asks whether it can wait. It should be dealt with promptly. The notebook belongs to the knowledge-wiki quickstart in anthropics/claude-quickstarts, where the "Run the build" cell normally archives the Managed Agents session itself, including after a kernel interruption. When the cell prints that a session was not archived, the user should archive that session by hand. The reason is cost: an open run keeps spending until it reaches the budget. The build session carries `BUDGET_USD` as a cap, and the platform stops new work there, to within one model request per working agent, so an unarchived run can go on using money up to that limit.